**Two of my coworkers are curious about Claude Code but haven't started. Should I put together a presentation for them?**

Skip the deck and sit down with each of them instead. The Claude Code champion kit recommends offering one fifteen-minute pairing session to anyone who is getting started, spent on their first task. The reasoning is that a single successful result on a person's own code persuades them more than any presentation can. Budget about fifteen minutes per person. The offer is a single session for each colleague, so it does not turn into an ongoing tutoring commitment for you.